Nothing crashed when a bike rental kiosk's developer asked Claude to reuse its short instructions, yet the bill never dropped. In Claude prompt caching, a prompt below the model's minimum length is processed without caching, even when marked with `cache_control`, and the API returns no error. The evidence is in the response usage, printed here in Python:

```python
import anthropic

client = anthropic.Anthropic()

response = client.messages.create(
    model="claude-opus-5-6",
    max_tokens=1024,
    cache_control={"type": "ephemeral"},
    system="You help customers pick a rental bike.",
    messages=[{"role": "user", "content": "Which bike suits hills?"}],
)
print(response.usage.model_dump_json())
```

If `cache_creation_input_tokens` and `cache_read_input_tokens` are both 0, nothing was cached, most likely because the prompt is too short. Claude Opus 5.6 needs 512 tokens. When a heavily reused prompt is only slightly under the line, expanding it can lower total cost, since cache reads cost much less than uncached input tokens.